Suppose a long piece of text sits in a file and has to become part of a Claude API request. With `curl`, the developer writes the JSON body manually. The Anthropic CLI (`ant`) takes a different route: the body comes from typed flags or from YAML piped to stdin, and the file's contents can be pulled into either a stdin body or a structured flag value by referencing it as `@path`.